Suppose your code catches refusals from a Claude model and resends the request to a second model with logic you wrote yourself. Perhaps it also keeps a long system prompt or conversation in the prompt cache, or you would like the second model to carry on from the partial answer instead of starting over. Each of these is a reason to redeem the token that a refusal returns. The feature to use is fallback credit, available in beta on the Messages API with the `fallback-credit-2026-07-01` header.